A food-truck menu translator built on the Claude API has no users yet, so its developer needs made-up menus to test it with and wants them to be tough in realistic ways.

Synthesized inputs are the lowest-fidelity material for an eval, the set of cases, runner and grading that measures a Claude app. Two things gathered beforehand make them usable. The first is three to five real examples from the developer, here perhaps menus from trucks she knows. The second is one sentence on what makes a case hard in this domain, for instance: "Dish names that are puns or regional slang, with no description underneath."

Synthesis then produces variations of those real menus instead of inventing cases from the system prompt alone. Skipping the anchors yields simplistic cases, and correcting them later costs more than writing cases by hand.